**Do I really have to write the tool loop myself in Java?**

*Checking stop reasons and assembling results feels like boilerplate. My tools are simple lookups.*

For that case, the Anthropic Java SDK offers a tool runner. It executes your tools and sends their results back to Claude on your behalf. Choose it whenever you have no need for custom control over how tools get executed.

The hand-written alternative, using the beta Messages API, has you checking for `BetaStopReason.TOOL_USE`, parsing each call with `BetaToolUseBlock.input(Class<T>)`, building result blocks with `contentAsJson(Object)`, and calling `client.beta().messages().create(...)` again. That route makes sense when you do want to control execution yourself. Simple lookups with no special handling fit the tool runner.